Work once limited to veteran technical leads moved to senior developers, and tasks once assigned to seniors moved to junior developers. Anthropic described this shift as a multiplier effect in its case study of Matillion, the data integration company. The case study tied the change to Claude Code, which eighty percent of Matillion's developers had adopted.